Several virtual environments sit on the shared workstation of a geology lab, where a field-notes summarizer calls the Claude API. A graduate student has just upgraded the project to the `anthropic` Python SDK 1.x and cannot tell whether the environment she activated holds the new packages or the old ones.

A single command, run in that environment, answers the question:

```
python -c "import anthropic, httpx2; print(anthropic.__version__)"
```

It imports `anthropic` together with `httpx2` and then prints the SDK version. The second import matters because 1.x moved its HTTP layer from `httpx` to `httpx2`, the maintained fork published by Pydantic. A printed version in the 1.x line shows that both packages load. The check is meant for an environment where 1.x is installed, which also means Python 3.10 or newer, the minimum version for 1.x.